**Appending a Claude response to history during tool use**

*My agent loop on the Messages API gets back `thinking` and `tool_use` blocks. What's the correct way to build the next request?*

Take the response's `content` and add it to `messages` as an `assistant` message without changing it, then add the next `user` message after it. In the Python SDK, with `message` as the response and `next_user_content` as your next turn:

```python
messages.append({"role": "assistant", "content": message.content})
messages.append({"role": "user", "content": next_user_content})
```

The `content` array can hold `thinking` and `tool_use` blocks alongside text. During tool use, those blocks must go back exactly as they came, so your loop shouldn't edit, rebuild or drop them between requests.